A marketing lead at a small furniture company keeps hearing that customers now get answers from AI tools as well as from ordinary search results. She wants one add-on for Claude that covers both kinds of results, from choosing which questions to track to writing up what she finds.

The Claude marketplace lists a plugin for this work: AI Search & SERP by Automations.app. SERP stands for search engine results page. The plugin bundles 12 independent skills for AI search answer and SERP observations, query panels, citations, brand visibility, locale, volatility, competitor evidence, attribution and structured reporting. Her request spans several of these areas, including query panels at the start and structured reporting at the end. To get it, she opens the plugin's marketplace listing and uses its "Add to Claude" link.